**Allow, and don't ask again** is an option that VS Code can show on the card that Claude Code's `/ship` command displays before committing and pushing. It requires Claude Code v2.1.347 or later. Selecting it has the same immediate effect as **Allow**: `/ship` commits, pushes, and opens the pull request, and Claude then reviews the change. It also saves a `Ship` allow rule for the repository in your user settings. Removing that `Ship` rule in `/permissions` makes Claude Code ask again.